A freshly installed self-hosted Claude Managed Agents server neither accepts repositories nor lets agents push, and each restriction is lifted separately. Repositories become acceptable once their Git hosts are named in `git.allowed_hostnames` (`CMA_GIT__ALLOWED_HOSTNAMES`). Pushing stays unavailable even then, until the permitted branches are named in `git.allowed_push_refs` (`CMA_GIT__ALLOWED_PUSH_REFS`). An operator who wants agents to deliver commits to a Git host therefore fills in both lists.